**Q: Networking owns our proxy and a firewall that filters by path. Do I need to involve them before upgrading self-hosted Claude Managed Agents from 0.16.0, or can they adjust afterward?**

Bring them in beforehand. For an upgrade from 0.16.0 or earlier, there are dedicated steps for proxies, firewalls, and model gateways. They apply if your deployment has any of these:

- a proxy
- a firewall with path rules
- a model gateway

Follow those steps before you upgrade, and also before anyone changes a proxy. Skipping them can make requests fail, and sessions can lose files. Tell the networking team about that second condition, so that they don't reconfigure the proxy ahead of the steps.